A team running a warehouse inventory service in Java wants Claude to write short restocking summaries. One engineer has started assembling request bodies by concatenating JSON strings and posting them by hand, and the code is getting brittle.

The Anthropic Java SDK fits this job: it gives applications written in Java convenient access to the Claude API. Requests are created with the builder pattern, meaning chained method calls that set each field and end in `build()`. The SDK supports both synchronous and asynchronous operations, so the service can either wait for each reply or work asynchronously. A synchronous request from the inventory service looks like this:

```java
AnthropicClient client = AnthropicOkHttpClient.fromEnv();

MessageCreateParams params = MessageCreateParams.builder()
    .maxTokens(1024L)
    .addUserMessage("Summarize today's restocking needs")
    .model(Model.CLAUDE_OPUS_5_6)
    .build();

Message message = client.messages().create(params);
```